**Your `ca.crt` fingerprint doesn't match what the Owner sees**

Two different values after an upload to a Claude Enterprise MCP tunnel mean the add has to be redone. Be careful about what gets revoked, because requests fail if a certificate authority (CA) that is in use is revoked. The Owner should revoke only the row just added, then add `ca.crt` once more. This is the fingerprint comparison step, and it uses the full fingerprint from the new row against your local one.